**Fields of an action log entry (email-agent demo)**

An action execution log entry records one run of a one-click chat action in the email-agent demo of the anthropics/claude-agent-sdk-demos repository. The Actions Specification (v2) gives it eight fields: `timestamp`, `instanceId`, `templateId`, `sessionId`, `params`, `result` (holding `success`, `message` and `data`), `duration` and `error`. In this successful run `error` is null, and the email's `to`, `subject` and `body` are written into the log file under `params`:

```json
{
  "timestamp": "2025-01-06T10:30:45.123Z",
  "instanceId": "act_abc123",
  "templateId": "send_email",
  "sessionId": "session_xyz",
  "params": {
    "to": "vendor@acme.com",
    "subject": "Payment Reminder",
    "body": "..."
  },
  "result": {
    "success": true,
    "message": "Email sent successfully",
    "data": { "messageId": "msg_456" }
  },
  "duration": 1250,
  "error": null
}
```